A product owner at a furniture retailer holds an approved one-page idea for a delivery tracker and has no analyst to turn it into something engineers can plan against. Anthropic's "The AI-native SDLC playbook" (Louis Claxton, August 21, 2026) gives a sample prompt for its Design stage. She attaches `intent.md`, the markdown file recording the idea, in a session where the organization's skills (its policies written down for Claude) are available, and sends:

```
Read the attached intent.md and produce a requirements and design spec for integrating it into our existing codebase. Apply the skills available to you so the plan conforms to our brand guidelines, security policies and UX standards. Document the spec fully as spec.md, ready to hand to the engineering team. Describe clearly any areas of concern, especially where you cannot satisfy contradicting policies.
```

The final sentence matters because flagged concerns are the points an analyst would have escalated. She works through those first.